**We're a PHP and C# shop. Are Claude Enterprise spend limits reachable from those SDKs, or must we drop to raw HTTP?**

Both SDKs expose the Spend Limits API under their beta namespace, as do the other languages and the `ant` CLI:

| Client | Entry point |
| --- | --- |
| PHP | `$client->beta->organization->spendLimits` |
| C#, Go | `client.Beta.Organization.SpendLimits` |
| Python | `client.beta.organization.spend_limits` |
| TypeScript | `client.beta.organization.spendLimits` |
| Java | `client.beta().organization().spendLimits()` |
| Rust | `client.beta().organization().spend_limits()` |
| `ant` CLI | `ant beta:organization:spend-limits` |

Casing differs by language, so copy the form for yours exactly. Whichever client you choose, it needs an Enterprise Admin API key from a Claude Enterprise organization, and it sends the `anthropic-version` header for you.